A QA tester is timing how long a ticketing connector's pop-up form stays open in Claude. One chat withdrew it after about a minute and a half, and another waited more than three minutes. She suspects a bug in the server.

The variation is expected for MCP elicitation, the Model Context Protocol feature through which a remote MCP server asks the person for input during a tool call. On specification version 2026-07-28, the longest time to answer differs between Claude chat conversations, from about 90 seconds to a little under four minutes. The clock also works in different ways. Some conversations have a limit for each answer. Others have a limit on the whole tool call, counted from the start of the call, or have both limits.

Her test plan should treat 90 seconds as the figure to design for, and treat longer waits as possible rather than guaranteed.